A Ruby developer on a wedding-planning app ported a Python script that fetched Claude's finished answer in one call. He treated the Ruby method's return value as a single message too, and his code didn't line up with what came back.

The difference lies in Anthropic's Ruby SDK. Its beta tool runner, created with `client.beta.messages.tool_runner(...)`, runs the tools Claude requests. Calling `runner.run_until_finished` returns all messages, whereas Python's `until_done()` gives just the final one. The Ruby result is a collection to iterate over. With `GetWeather` and `CalculateSum` defined as `Anthropic::BaseTool` subclasses:

```ruby
client = Anthropic::Client.new
runner = client.beta.messages.tool_runner(
  model: Anthropic::Model::CLAUDE_OPUS_5_6,
  max_tokens: 1024,
  tools: [GetWeather.new, CalculateSum.new],
  messages: [
    {role: "user", content: "What's the weather like in Paris? Also, what's 15 + 27?"}
  ]
)

all_messages = runner.run_until_finished
all_messages.each { |msg| puts msg.content }
```

This prints the content of every message in the run.